**Briefing: why lead scores go flat**

Lead scoring ranks prospects on dimensions such as company fit, recency, engagement and age. The file crm-of-record.md in Anthropic's Small Business plugin describes several ways that trusting a CRM field leaves one of these dimensions flat or meaningless.

*Missing company link.* HubSpot scores company fit from the contact's associated company record, which takes a second hop. If the association is missing, the fit dimension scores flat without any warning. A Zoho CRM lead avoids the problem because its `Company` field sits directly on the lead, so the file rates company fit as more reliable when Zoho is the CRM of record. Salesforce leads also have a plain `Company` field, and Salesforce contacts use `AccountId` → `Account.Name`.

*Empty last touch.* The last-touch field is `notes_last_contacted` in HubSpot, `LastActivityDate` in Salesforce and `Last_Activity_Time` in Zoho. Completed Tasks and Events set the Salesforce value, which is null where nothing was ever logged. Zoho's value is frequently null on Leads, and it can be null on every open lead while being populated on every deal. Recency and engagement then have nothing to rank on, and the scores collapse. Skills are told to say that the signals are empty, to avoid presenting the order as a ranking, and to lean on the mailbox cross-check.

*Identical creation times.* Every open Zoho lead can carry the same `Created_Time` down to the second. That pattern is a bulk-import stamp, and lead age computed from it means nothing. HubSpot's `createdate` and Shopify's `createdAt` hold the same trap, which the file summarizes as "the date a record was imported is not the date the relationship started." Skills should look for suspiciously identical timestamps before they score anything on age.